**Q: If I turn off project sharing in a Claude Enterprise custom role, that revokes everything those members already shared, right?**

It doesn't. Turning off the Share projects capability leaves existing shares unchanged. In a Claude Enterprise custom role, Share projects is the ability to share projects with other users, with groups, or with your organization. Removing it takes that ability away from the affected members, while projects they shared earlier stay shared.

There is also a limit when the capability is on: the new version of projects, which is in beta, can't be shared. A member who has Share projects still won't be able to share a project of that new type. Custom roles apply only to members whose role is set to "Custom."